**Case study: a speakerphone designed by Claude, and what it implies for retesting**

The Claude Academy course AI Fluency for Scientists (beta) uses an engineering result to show how quickly an AI limitation can disappear.

**The earlier result.** Anthropic's science team reported that earlier Claude models could not reliably lay out a circuit board.

**The retry.** Anthropic tried again with a newer Claude model and a short prompt for a speakerphone. Claude worked inside the design software of a circuit board company, one with which Anthropic has a commercial relationship. It drew the circuit, laid out the board, designed the case and wrote the firmware.

**The outcome and its limits.** Engineers built the prototype, and it worked without any fixes to the circuit. The prototype was neither validated nor certified.

**What the course draws from it.** The case opens the lesson "Find the limit," whose key takeaway is that AI capabilities keep shifting and improving. A failure on an older model is a reason to try the task again on the newest one.

**Making the retry systematic.** New models come out often, and their public scores say little about a particular scientist's work. For that reason the course closes with "Set benchmarks for the progress that matters to you," where learners build a repeatable benchmark from the tasks they care about. When a new model is released, the benchmark tells them within minutes whether it is better at their work. Learners also decide in advance what they will do once a model shows that improvement.